Ravi inherited a log file full of mixed records and bare identifiers from a departed colleague's tooling. He needs to pick out the entries describing who belongs to an access group and tell group identifiers from person identifiers.

Anthropic's example response for List RBAC Group Members, a beta organization endpoint of the Claude API, gives him patterns to look for. These three fields appear in the example member object:

```json
"rbac_group_id": "rbac_group_012rppKaSVsmTo6NqRDXQXNF",
"type": "rbac_group_member",
"user_id": "user_01WxYzAbCdEfGhJkMnPqRsTu"
```

The `type` value `"rbac_group_member"` marks the record as a member of an RBAC (role-based access control) Group. In the example, the group's ID begins with `rbac_group_` and the user's ID begins with `user_`. Ravi filters on `type`, then sorts the IDs by prefix. These records come from the RBAC Groups API, which is available only to Claude Enterprise organizations.